An invoice-processing tool pulls vendor names and totals out of scanned text. To nudge the model toward JSON, the developer wrote the first character of the model's reply for it, adding an opening brace as the last message in the conversation. The trick ran on Claude Haiku 4.5, but Claude Haiku 5.5 rejects the request.

Starting the model's reply this way is called assistant message prefill. Claude Haiku 5.5 returns an error for it, a breaking change from Claude Haiku 4.5. In a Claude API request to Claude Haiku 5.5, the `messages` array has to end with a user turn. The developer should delete the trailing assistant message that holds the brace, so that the final entry in `messages` is the user turn carrying the invoice text and the extraction request.